`/claude-api` is a slash command in Claude Code, Anthropic's agentic coding tool that works from the terminal or an IDE. Release 2.1.285 placed a restriction on where the command can be started: it can no longer be run from Remote Control clients, meaning clients connected to a session through Claude Code's Remote Control feature.